Autocomplete shows nothing useful when a Ruby developer at a wedding-planning site looks for agent methods directly on the Anthropic client object. A teammate's Python notebook already drives Claude Managed Agents, so the feature clearly exists somewhere.

The missing step is `beta`. Managed Agents support in the SDKs is beta, and in the Anthropic Ruby SDK the namespaces are:

```ruby
client.beta.agents
client.beta.sessions
```

The first is for agents and the second for sessions. The Python and TypeScript SDKs use these same two paths, `client.beta.agents` and `client.beta.sessions`, which is why the notebook points the Ruby developer to the right place. The shared spelling covers the namespaces. For the methods and parameter shapes inside them, the reference for Ruby is the `anthropic-sdk-ruby` repository under `github.com/anthropics/`.